**How Anthropic's on-call agent gathers context**

Service alerts, configuration changes and pull request updates appear in channels other than the on-call channel, so Anthropic's CI team set its agent to watch relevant channels where the agent is also a member. For hands-on investigation, the agent uses a service account of its own and a CI engineer's tools, Datadog and Grafana being examples. That access was configured once, by an administrator, for the channel. The agent is Claude Tag, as engineer Sachin Malhotra described it on August 18, 2026.